Brainstorming, streamlining internal processes, creating and translating content, and writing code were the kinds of work that Anthropic reported early customers doing with Claude for Work. The list appeared under "Customer spotlights" when Anthropic announced the Claude Enterprise plan on September 10, 2024. The two early customers it gave as examples were GitLab and Midjourney.